Two members of the same organization can have different roles and different books of business, and Salesforce's plugin for Claude tailors its 37 sales skills to each of them. The tailoring begins when a person opens the plugin for the first time, at which point it learns their role and book of business. The component responsible is the setup skill, bundled with Salesforce in Claude, a beta on paid Claude plans for Salesforce-approved organizations.